# Design note: the retrieval layer for a Claude ticket classifier

**Context.** The Claude Cookbook guide "Classification with Claude" classifies insurance support tickets in Python with Claude Haiku 5.5. To cut confusion between look-alike categories, it adds retrieval-augmented generation (RAG), which inserts retrieved labeled examples into the prompt.

**Data flow.**

1. All 68 training tickets are turned into embeddings, numeric vectors produced by VoyageAI's embedding model.
2. A new ticket is compared with them by cosine similarity, and the 5 most similar are selected.
3. Those examples are added to the prompt that Claude uses to choose a label.

**Component.** One small class, `VectorDB`, handles embedding storage and similarity search.

```python
import os
import voyageai

class VectorDB:
    def __init__(self, api_key=None):
        if api_key is None:
            api_key = os.getenv("VOYAGE_API_KEY")
        self.client = voyageai.Client(api_key=api_key)
        self.embeddings = []
        self.metadata = []
        self.query_cache = {}
        self.db_path = "./data/vector_db.pkl"
```

A caller may pass a key directly. Otherwise the constructor reads the `VOYAGE_API_KEY` environment variable before creating the `voyageai.Client`. The object holds three pieces of state: the embeddings, the metadata for each example, and a cache of query embeddings. Its database file is `./data/vector_db.pkl`.

**Rationale.** Three properties make this design suit classification. Seeing how comparable tickets were labeled helps Claude separate categories whose meanings are close. Supplying a few examples in the prompt improves accuracy while the model itself stays unchanged, with no fine-tuning. The lookup also runs per ticket, so the examples in each prompt are chosen for that ticket and are not a fixed set.